**Handling a declined request in application code**

Server-side fallback and client-side fallback aren't the only ways to get an answer when a Claude model declines. An application can watch for the refusal itself, then resend the request with `model` set to a second model's ID on its platform. From there, the following turns should stay with that second model. The second model validates the request like any other, so model-dependent fields need checking. Anthropic's worked example of this approach is titled "Retrying a refused request on another model."